`input_tokens` grows on a resuming request under Resumable Messages, a beta feature of the Claude API. A resuming request is one that continues a paused turn. The earlier output that the model sees on that request is billed as input. The incomplete block, meaning the content block that was unfinished when the turn paused, counts toward `input_tokens`.